**Q: How badly does a 16,384 `max_tokens` hurt an agent, really?**

Anthropic measured it on an internal repository-task benchmark, one attempt per task, at each model's default Messages API effort. Costs are at list prices:

| Model | `max_tokens` | Solved | Cost per solved task |
| --- | --- | --- | --- |
| Claude Opus 5.5 | 16,384 | 57.6% | $5.38 USD |
| Claude Opus 5.5 | 64,000 | 75.6% | $5.38 USD |
| Claude Fable 5.2 | 16,384 | 20.3% | $27.96 USD |
| Claude Fable 5.2 | 64,000 | 77.4% | $24.42 USD |
| Claude Fable 5.2 | 128,000 | 78.2% | $24.52 USD |

The 16,384 cap ended 25% of Claude Opus 5.5's attempts and 85% of Claude Fable 5.2's. Those rows average two runs; the others are single runs. Compare caps only within a model, because the two models were measured separately.